Skills, the folders of instructions, scripts and resources that Claude loads when relevant, are Anthropic's recommended choice when Claude needs to perform specialized tasks consistently and efficiently. The March 5, 2026 guide "Skills explained" names three ideal uses. Organizational workflows cover brand guidelines, compliance procedures and document templates. Domain expertise covers Excel formulas, PDF manipulation and data analysis. Personal preferences cover note-taking systems, coding patterns and research methods.